**Two jobs when a group gets Claude Code**

Giving a group Claude Code in Claude Enterprise splits into two jobs. The person running the rollout picks the groups, using the same steps as for Claude chat or any other surface: switch it on organization-wide, then attach it to those groups' roles. A second person, typically the platform or engineering lead familiar with each team's repositories, limits the files, commands and network destinations it may reach per group. Only Claude Code carries this extra boundary, because it runs within the engineering environment, and the boundary is written in Claude Code's managed settings.